**Q: Terse one: shape of a file entry in `resources` for `client.beta.sessions.create` (Claude Managed Agents, TypeScript)?**

It has three fields, `type`, `file_id` and `mount_path`:

```ts
const uploaded = await client.beta.files.upload({ file })
const session = await client.beta.sessions.create({
  /* ... */
  resources: [{ type: 'file', file_id: uploaded.id, mount_path: '/data.csv' }],
})
```

`type` is the literal `'file'`. `file_id` takes the ID of the file you uploaded, so the upload has to happen first. `mount_path` says where the file is mounted, and it must be an absolute path such as `/data.csv`. Expect the created session to report a different ID at `session.resources[0].file_id`, since session creation makes a session-scoped copy of your file.